`TUNNEL_CLIENT_IMAGE` and `PROXY_IMAGE`, set in the `.env` file, select the images that a Docker Compose install of a Claude Enterprise MCP tunnel runs after you rebuild them with a forward proxy's certificate authority (CA). `TUNNEL_CLIENT_IMAGE` takes your `tunnel-client` image. `PROXY_IMAGE` takes your `tunnel-gateway` image, the one that runs the setup component and `mcp-proxy`. Write each value as `<repository>@<digest>`, and set a variable only for an image that you built. Each host must also be signed in to your registry.

```
PROXY_IMAGE=<repository>@<digest>
TUNNEL_CLIENT_IMAGE=<repository>@<digest>
```